**Ask before making ignore rules uniform in claude-for-legal**

A contributor who wants to make every plugin's ignore rules identical in `anthropics/claude-for-legal` is told to ask first. The contributor guidance in the root `CLAUDE.md` acknowledges that small variations exist across plugins and judges that they are probably deliberate, without claiming certainty. The files in question are the `.gitignore` files kept inside the individual plugin directories.